An additional 50% cost savings was what Anthropic said batch processing offered to users of a 1 million token context window. For lower latency along with lower costs, Anthropic pointed to prompt caching used together with long context. Both options appeared in the August 12, 2025 announcement of 1M token context for Claude Sonnet 4.